**Writing an onboarding runbook. We use both Claude Platform on AWS and Claude Models on Google Cloud (Anthropic managed). Is "assign Workspace Developer role" a step on either?**

Leave that step out for both. On Claude Platform on AWS and on Claude Models on Google Cloud (Anthropic managed), you don't assign members or workspace roles at all, and that holds inside the Claude Console too. Your cloud provider's identity and access management (IAM) decides who can call the API in a workspace.

Your runbook should describe IAM changes instead. On AWS, that means policies naming the workspace's Amazon Resource Name (ARN). On Google Cloud, it means IAM roles granted on the project, which apply to every workspace in that project.